An internal auditor at a hospital system needs to review what staff did in Claude sessions on their own computers last week. The organization is on a HIPAA-ready Claude Enterprise plan, and the HIPAA configuration is applied to Claude Code (local mode) and Claude Cowork (local mode).

The Compliance API fits this job. When it is turned on for the organization, Claude Code (local mode) and Cowork (local mode) sessions appear in it, and this access is covered under Anthropic's Business Associate Agreement (BAA). Sessions are readable for up to 30 days, so the auditor should schedule reviews inside that window. One exception can leave a gap: while the organization has zero data retention (ZDR) for Claude Code, Claude Code sessions aren't captured in the Compliance API.